A developer working on a recipe chatbot in C# notices two requests to the Claude API for every question a user asks. His code stores the result of `client.Messages.CreateStreaming(parameters)`, loops over it to display text, and afterwards calls `.Aggregate()` on it to get the complete reply.

The cause is how streams work in the Claude API C# SDK: each pass over a stream sends a new request. The loop is one pass and `.Aggregate()` is another.

He should pick one approach. `.Aggregate()` alone fits when only the final `Message` is needed. The chatbot also displays text live, so it should collect events in a `MessageContentAggregator` during its single loop:

```csharp
var aggregator = new MessageContentAggregator();
await foreach (RawMessageStreamEvent streamEvent in client.Messages.CreateStreaming(parameters).CollectAsync(aggregator))
{
    if (streamEvent.TryPickContentBlockDelta(out var delta) &&
        delta.Delta.TryPickText(out var text))
    {
        Console.Write(text.Text);
    }
}
Message message = aggregator.Message();
```